**Q: I assumed diagnosis coding was basically a lookup: read the note, find a code for each condition. Does Anthropic's icd10-cm-skill see it that way?**

No. The icd10-cm-skill, part of the Claude for Healthcare plugin, splits the job of coding a clinical note into two distinct steps. The first is deciding *which* conditions belong on the claim for that encounter. Only after that comes the second step, finding the *exact* ICD-10-CM code for each condition that made the cut.

The skill notes that both steps cause errors. Coders miss claims by listing the wrong conditions, and they also miss them by choosing the right condition but coding it at the wrong specificity. Finding a code for every condition in the note would skip the first decision entirely.